Sometimes a Python project that calls the Claude API turns out to be on `anthropic` 1.x before the upgrade from 0.x begins. Its version requirement can stay as it is, since there is nothing to raise. What is left is reviewing and fixing the code that uses the SDK, so the job becomes a call-site cleanup with no dependency bump.